**Q: New to in-house employment work here. What does Claude for Legal offer for running internal investigations and for writing company policies?**

Two agents in the `employment-legal` plugin of Anthropic's Claude for Legal handle those tasks. Investigation Lead opens, tracks, adds to and summarizes internal investigation matters, so it covers more than the word "open" in its command suggests. Policy Drafter drafts employment policies and includes state supplements where the law differs.

```
/employment-legal:investigation-open
/employment-legal:policy-drafting
```

Use the first command for Investigation Lead and the second for Policy Drafter. The summaries and policies are drafts for attorney review, and the attorney using the plugin is responsible for the legal positions taken in the work product.